**I've got a 700,000-word archive that fit into one million tokens on an older Claude model. Will it still fit in Claude Opus 4.7's 1M window?**

Probably not. Claude Opus 4.7 introduced the current tokenizer, the component that splits text into tokens, and on it 1M tokens corresponds to roughly 555k words or 2.5M Unicode characters. Models released before Claude Opus 4.7 fit about 750k words into the same 1M tokens, which is why your archive had room there. At 700,000 words it is well over the roughly 555k-word estimate for Claude Opus 4.7. Both numbers are approximations, but sizing estimates made for earlier models should be redone with the 555k-word or 2.5M-character figure.